# Troubleshooting: tool calls denied or startup failing in a Claude Agent SDK agent

The first thing to check for each symptom here is the permission mode, the Claude Agent SDK option that governs whether the agent seeks approval before it uses tools. Python names it `permission_mode` and TypeScript names it `permissionMode`. Six values are valid: `"default"`, `"acceptEdits"`, `"plan"`, `"dontAsk"`, `"auto"` and `"bypassPermissions"`.

**Symptom: in `"default"` mode, calls are rejected and no prompt appears.**
This mode hands any call that needs approval, and that no allow rule (an auto-approval rule) covers, to the `canUseTool` callback. A missing callback means denial. Interactive applications should add a tool approval callback so that the prompts reach the user.

**Symptom: a headless agent in `"dontAsk"` mode has some calls refused.**
That is the mode's purpose. It is built for agents with nobody available to approve, so a call that would display a permission prompt is denied. Most calls that match an allow rule go through, though not all of them. An installed mod can also approve some of the calls that would otherwise be denied.

**Symptom: the agent fails at startup in `"bypassPermissions"` mode on Linux or macOS.**
Check which user runs the process. On those systems the agent has to run as a non-root user in this mode.

**Symptom: in `"bypassPermissions"` mode, a tool missing from `allowedTools` ran anyway.**
The mode executes tool calls with no approval step, and that includes unlisted tools. Only a few calls are still sent to `canUseTool`. Keep it to CI, containers or other isolated environments, where the agent's actions can't affect systems you care about.